**Setting an advisor from the desktop app, the Agent SDK, `-p`, or Remote Control**

Someone using Claude Code over Remote Control, in the desktop app, through the Agent SDK, or non-interactively with `-p` has no terminal picker for choosing the model that Claude consults as its advisor. The deprecated advisor tool can still be controlled there by typing an argument. A model name such as `opus` sets the advisor, and `off` disables it. Both are arguments to the `/advisor` command:

```
/advisor opus
/advisor off
```